An old blog post tells a developer at a furniture maker to add a preview flag before managing the reusable abilities she wants to give her product-manual assistant. She is unsure whether the advice is still current.

It is out of date. The feature she is calling is the Claude Skills API, and it has left beta. Skills API requests work with no beta header at all, so she can leave the line out.

Copying the old flag, `skills-2025-10-02`, would not break her requests, but it has a side effect: responses come back in the old beta shapes. If her assistant is a Claude Managed Agents agent, whose saved config has a `skills` field set through `POST /v1/agents`, that creation call is a separate matter. Managed Agents is in beta and needs `managed-agents-2026-04-01`, which the Anthropic SDK adds to `client.beta.agents.*` calls automatically.